**We already handle OAuth errors for Linked billing. How much of that carries over when we add signing in with Claude?**

The shared part carries over. The OAuth protocol errors that you handle for Linked billing apply to signing in with Claude too, except those about billing.

Five error codes need another look, because sign-in treats some of their cases differently: `access_denied`, `invalid_scope`, `invalid_grant`, `invalid_client` and `unauthorized_client`. As an example, `invalid_client` on a sign-in refresh can mean that **Offline access** is off on the app's **Permissions** tab, and not only that a client assertion failed. Likewise, `access_denied` on the redirect may come from someone who can't approve the request at all.

Sign-in is a Beta Service, so this behavior can change during the beta.